**Q: Here's a weird one. My HTTP wrapper calls several Claude Compliance API endpoints without any version header. Some calls succeed, and others come back with a 400. Is something flaky?**

That pattern matches how the Compliance API treats a missing `anthropic-version` header, because the handling depends on the endpoint. Some endpoints under `/v1/compliance/*` reject the request with a 400 `invalid_request_error`. The others accept it and process it as version `2023-06-01`, so your successful calls ran under that version. Have the wrapper add the header to every request with an available version, for example `anthropic-version: 2026-10-21`. With the header always present, the same code works on every endpoint.